**How a message can reach the wrong remote machine from Claude Desktop**

Picture a user who sends a message while their remote host is unreachable. The organization's tool then assigns the same host name to a fresh machine. Because Claude Desktop is able to connect unattended, that message can be delivered to the fresh machine even though no one is at the keyboard. The warning applies to machines created by the command in an `sshHostCommands` entry. The order of operations that prevents it is for users to stop using the machine in Desktop first, and for the tool to delete it afterward.